**Can I key my tool-overhead lookup on "sonnet" and ignore the version number?**

That lookup would give wrong results, because the size of the Claude API tool use system prompt is specific to each model version and is not shared across a family. This is the prompt that the API adds automatically when a request uses `tools`. With `tool_choice` of `auto` or `none` and at least one tool provided, the Sonnet versions differ like this:

- Claude Sonnet 4.6: 497 tokens
- Claude Sonnet 5: 354 tokens
- Claude Sonnet 5.5: 286 tokens
- Claude Sonnet 5.6: 285 tokens

Key the lookup on the exact model version and on the `tool_choice` value, since Claude Sonnet 5 rises to 474 tokens with `any` or `tool`.